Instrument Data to Allotrope is a Claude skill designed for three groups: lab scientists, data managers and informatics teams. What they share is work with laboratory instruments whose outputs differ from one another. The skill lets them standardize those disparate outputs into a consistent format, Allotrope Simple Model (ASM) JSON or flattened 2D CSV, without writing code from scratch.